The Console session URL opens a live view of a Claude Managed Agents session, an alternative to parsing the event stream during development:

```
https://platform.claude.com/workspaces/{workspace}/agents/sessions/{session.id}
```

`{session.id}` comes from the created session. For `{workspace}`, the value `default` works only when the API key belongs to the org's Default workspace. Any other key needs the workspace's ID. The session response does not carry that ID, so read it from the Console URL bar or keep it as a config value.